**Fetching more than one page of user activity**

A response of per-user activity from the Claude API holds 100 results unless the caller asks for another size between 1 and 1000. To continue past those results, the caller takes the opaque cursor returned in `next_page` and sends it on the following request. On List User Activity, a Claude Enterprise endpoint, the page size goes in `limit` and the cursor goes in `page`.

```http
GET /v1/organizations/analytics/users?limit=1000
GET /v1/organizations/analytics/users?limit=1000&page={next_page}
```